Streamable HTTP is a standard transport in Model Context Protocol (MCP) revision 2026-07-28. Every message goes out as an HTTP POST to a single MCP endpoint. A reply comes back in one of two forms: a JSON object, or an SSE (Server-Sent Events) stream that is scoped to that request. The other standard transport in this revision is stdio.